Consider this target for a Model Context Protocol (MCP) server used through the beta MCP connector in the Claude Messages API: `search_events` on and not deferred, `list_events` on with its description withheld from the model at first, and everything else off. These `mcp_toolset` fields produce it:

```json
"default_config": { "enabled": false, "defer_loading": true },
"configs": {
  "search_events": { "enabled": true, "defer_loading": false },
  "list_events": { "enabled": true }
}
```

`list_events` gets `defer_loading: true` by inheritance, while `search_events` overrides it with `false`. The arrangement is the mixed pattern, an allowlist combined with per-tool configuration.